**Five mistaken beliefs about running Claude Managed Agents**

Each belief below concerns Claude Managed Agents, which is in beta, and each is followed by its correction.

**"A transcript goes away when the work ends."** Sessions are stateful resources, and a transcript persists until you delete it. Managed Agents is not currently eligible for Zero Data Retention (ZDR) or for HIPAA Business Associate Agreement (BAA) coverage. The single ZDR exception is self-hosted Managed Agents under Legacy ZDR.

**"Archiving clears a session out."** An archived session still has its history. Only deletion removes that history, so delete the sessions you no longer need.

**"The sandbox lasts as long as the history."** The two follow different rules. History waits for your delete, while sandbox state is kept for 30 days after the sandbox is created.

**"A quiet webhook endpoint means that nothing needs me."** You can miss a delivery. Pair webhooks with a scheduled job that lists your sessions and inspects the idle ones.

**"A session that needs my answer is always idle."** There are two cases in which a tool call can wait for your answer while the status remains `running`: when workflow runs are open, and when the session uses async tools. Respond to each such call as its event arrives rather than waiting for the session to go idle. With async tools, the scheduled job should also look through `running` sessions for calls that are still unanswered.